A newly hired analyst at a consulting firm is asked to brief her manager on a design software company before a client call. She needs to say in a few lines what the company does, how big it is and which AI provider sits behind its prototyping tool.

The company is Figma. Anthropic's customer case study describes Figma as the collaborative design and development platform where teams create digital products, from initial concepts to shipped experiences. The case study lists it as a large company in the software industry, located in North America, and names its Anthropic product as the Claude Platform. Claude powers Figma Make, through which Figma lets teams turn ideas and static mockups into fully functional, interactive software. Those points give the analyst the company, its size, its region and its link to Anthropic.